**Running synthesis after every interview day**

A team can have Claude Cowork pick up new transcripts each weekday at 6pm, re-run a synthesis skill the team saved, such as `/interview-findings`, update the findings doc and note which themes moved. One condition applies if the study folder lives on your computer: Claude can reach it only while the machine is on and awake and the Claude desktop app is open. The feature is a scheduled task, set up by asking Claude for one or through Scheduled in the sidebar.